Sofia's company reaches Claude through its AWS account, and she holds AWS credentials in her shell. She wants to read back a stored customer record, but the command a colleague shared uses `api.anthropic.com` and a bearer key.

On Claude Platform on AWS, the beta Get User Profile endpoint, which fetches the record of an entity a platform serves, has a regional host and an AWS SigV4 signature:

```bash
curl https://aws-external-anthropic.$AWS_REGION.api.aws/v1/user_profiles/$USER_PROFILE_ID \
    -H 'anthropic-version: 2026-10-21' \
    --aws-sigv4 "aws:amz:$AWS_REGION:aws-external-anthropic" \
    --user "$AWS_ACCESS_KEY_ID:$AWS_SECRET_ACCESS_KEY" \
    -H "x-amz-security-token: $AWS_SESSION_TOKEN" \
    -H "anthropic-workspace-id: $ANTHROPIC_AWS_WORKSPACE_ID"
```

The `--aws-sigv4` and `--user` options sign the request with her access key ID and secret access key. Three headers accompany it: `anthropic-version`, `x-amz-security-token` for the session token, and `anthropic-workspace-id` for the workspace. Her region appears twice, in the hostname and in the signing string.